**Out-of-order arrivals at an MCP webhook endpoint**

A later event can show up at a callback URL before an earlier one, and the same message can show up twice. Both effects are expected. They follow from independent per-event retries with exponential backoff after non-`2xx` responses, the same convention that Stripe, GitHub, Shopify and Standard Webhooks use. An endpoint handles repeats by comparing `webhook-id` values, and it sorts on the event's `timestamp` when it needs ordering. This is the webhook delivery model of the Model Context Protocol Events Extension, specified in SEP-3415 (created 2026-10-05).